A connector tool can run unprompted in a local or SSH Claude Code session in Claude Desktop even when the member's Claude Enterprise custom role requires confirmation. In those sessions, Claude Code's permission mode and saved rules govern, unless the organization-wide tool policy is set to "Always ask" as well. Elsewhere, the role setting leaves all tools usable, has members approve every call, and drops "Always allow" from their personal menu. That role-level connector permission is "Always ask."